Enterprise configuration for Claude Desktop is available to organizations on Team or Enterprise plans. It offers three ways to manage how the desktop app behaves: admin console controls, such as the toggle that grants access to Claude Code in the app; managed settings files, whose keys override project and user settings; and device management policies.